**Q: I've built gallery views before, so I'm curious: where does my own video land in the grid from the Zoom plugin's Windows example, and how are the others placed?**

Your own video takes the top-left cell, and remote videos follow it. The Zoom Video SDK example in anthropics/knowledge-work-plugins does this in `VideoCanvasManager::UpdateLayout()` with a running `index` that starts at 0. The self window, when it exists, is positioned first. Each window's cell comes from `row = index / cols` and `col = index % cols`, where `cols` is the number of grid columns, so cells fill row by row. The move and resize happen through `SetWindowPos` with the `SWP_NOZORDER` flag.

```cpp
int row = index / cols;
int col = index % cols;
SetWindowPos(hwnd, NULL,
             col * cellWidth, row * cellHeight,
             cellWidth, cellHeight,
             SWP_NOZORDER);
index++;
```